Between 7 and 30 days, whichever length was picked, is the time available to undo a planned key deletion before everything the key encrypted becomes permanently unreadable. Canceling alone won't bring a customer-owned Amazon S3 bucket in the Enterprise Frontier Safeguards (EFS) beta back, because AWS keeps the key in a disabled state until you enable it. If someone merely disabled it without scheduling deletion, re-enabling is the whole repair. These steps concern the bucket's KMS key.